Asking the model `claude-opus-5-6` a single question from TypeScript needs one awaited call to the Claude API. The question goes into the `messages` array as an object with `role: "user"`, next to the model id in `model` and a `max_tokens` value such as `16000`. On a client built from `@anthropic-ai/sdk`, the method that takes this object is `client.messages.create`.

```typescript
// client is an Anthropic instance from @anthropic-ai/sdk
const response = await client.messages.create({
  model: "claude-opus-5-6",
  max_tokens: 16000,
  messages: [{ role: "user", content: "What is the capital of France?" }],
});
```